**Planning a long-document pipeline: which context limit should I design for?**

*We feed whole repair manuals to Claude. We're moving from the Claude API to Claude Models on Google Cloud (Anthropic managed), and my teammate insists we rewrite the chunking logic because cloud marketplaces always trim the window.*

Keep the chunking you have. Claude Models on Google Cloud (Anthropic managed) is the Claude API, run by Anthropic and reached through your Google Cloud project, and its context window sizes match the Claude API's. The size is still set per model, so the figure to design around is the limit for the model you call. If you keep the same model after the move, its context window is the same size as before.